So that Enterprise organizations keep only the Claude Tag sessions they need, Anthropic added two ways to remove them, as announced on December 4, 2026. One is automatic and applies after a set period of inactivity. The other handles a single session per request and uses a beta Compliance API endpoint. The transcripts are deleted together with the sessions. The changelog entry is titled "Enterprise organizations can now delete Claude Tag sessions".